Deprecated and Retired are model lifecycle terms whose definitions live on Anthropic's Model deprecations page. A Microsoft Foundry user meets the first term on Claude Opus 4.5, which Foundry lists as deprecated. Dates on the Model deprecations page hold for Foundry as well, with one exception: where Foundry has its own date for a model, Deprecation history gives that date.